Writing an access policy for a parking-space finder, an engineer wants the staging server limited to one area of Claude Platform on AWS and hunts for a special AWS identifier to name it.

He already has it. Workspaces are the primary IAM resource on this platform, and the ID that inference and resource requests carry in the `anthropic-workspace-id` header is also the resource segment of the workspace ARN. The ID is `wrkspc_` followed by an alphanumeric identifier, and the ARN has this form:

```text
arn:aws:aws-external-anthropic:{region}:{account-id}:workspace/{workspace-id}
```

For a workspace `wrkspc_01AbCdEf23GhIj` in `us-west-2` under account `123456789012`, it reads:

```text
arn:aws:aws-external-anthropic:us-west-2:123456789012:workspace/wrkspc_01AbCdEf23GhIj
```

He uses that ARN in the staging role's IAM policy to grant access to this workspace, and can deny access to others by their ARNs. The server sends the same ID in its header.